Sparing sellers from copy-pasting, tab switching, and explaining the same context again is the reason Anthropic gives for linking Claude to sales software. A team on Salesforce uses Salesforce's connector, and a team on HubSpot uses the HubSpot connector. Other examples of connected tools include Gong, Fireflies, Clay, ZoomInfo, Apollo, Outreach, and Docusign, along with email and calendar. Anthropic describes these connections on its Claude for sales page under "Connect to your revenue stack."